Re-attaching the same resume and planning documents at the start of each new chat, then repeating your situation, is avoidable in Claude. Create a Project for your career work and upload the resume, action tracker and skills log a single time to its Project Knowledge. Any conversation you start within that Project can use those files automatically, with no further uploads or background explanation needed.